**First time with the Compliance API here. I want a table of every group with its people. What's the order of calls?**

Start with List Compliance Groups, which pages through both RBAC (role-based access control) groups and SCIM-provisioned ones. Then call List Compliance Group Members once per group ID. If you already know an ID and want only that group's record, Get Compliance Group returns it. Both list calls accept the same `limit` and `page` parameters as the organization users endpoint. Your key needs `read:compliance_org_data` for groups and `read:compliance_user_data` for members.

```bash
curl --fail-with-body -sS -G \
  "https://api.anthropic.com/v1/compliance/groups" \
  -H "x-api-key: $ANTHROPIC_COMPLIANCE_ACCESS_KEY" \
  -H "anthropic-version: 2026-10-21"

curl --fail-with-body -sS -G \
  "https://api.anthropic.com/v1/compliance/groups/rbac_group_01P9qRsTuVwXyZa2BcDeFgHjK/members" \
  -H "x-api-key: $ANTHROPIC_COMPLIANCE_ACCESS_KEY" \
  -H "anthropic-version: 2026-10-21"
```